**Q: Is "Sign in with Claude" stable enough to ship in our production app?**

Treat it with caution. Signing in with Claude is a Beta Service, meaning prerelease software, and it might not be suitable for production use. Its endpoints, parameters, and behavior can change during the beta, so sign-in code that works today may need updates later.

On the legal side, the feature is provided under your agreement with Anthropic, such as the Commercial Terms of Service, together with the Service Specific Terms. Read those before you commit, and weigh whether your product can absorb changes to the sign-in flow while the beta lasts.